`retention_elapsed` is the `content_unavailable` reason that the Compliance API uses for content lying past the organization's retention boundary. On GET `/v1/compliance/apps/sessions/local/{local_session_id}/messages`, turns at or before the child organization's boundary are never returned. A local session that straddles the boundary carries one leading placeholder message with `reason: "retention_elapsed"`, and that single placeholder stands in for every pre-boundary turn.